A Claude for Government member who signs in to Claude Desktop and finds no models to choose from has an account issue to investigate, because the device's configuration is not the cause. An organization owner should look at the member's seat tier, which the Users page under People in the admin view lists beside each member's role, and at that tier's models. Claude Desktop then needs a restart. This is the procedure for an empty model picker.